`onMicSpeakerVolumeChanged` is one of five device callbacks in `IZoomVideoSDKDelegate`, the C++ event interface of the Zoom Video SDK for Windows, and it receives the mic and speaker volumes as unsigned integers. The other four are `onAudioDeviceStatusChanged`, `onTestMicStatusChanged`, `onSelectedAudioDeviceChanged()` and `onCameraListChanged()`. The interface also has four network callbacks, for video network status, proxy detection, proxy settings and SSL certificate verification failure. The Windows API reference in the partner-built Zoom plugin of Anthropic's knowledge-work-plugins repository lists both groups.

```cpp
// Device callbacks
virtual void onMicSpeakerVolumeChanged(unsigned int micVolume,
                                      unsigned int speakerVolume) = 0;
virtual void onAudioDeviceStatusChanged(ZoomVideoSDKAudioDeviceType type,
                                       ZoomVideoSDKAudioDeviceStatus status) = 0;
virtual void onTestMicStatusChanged(ZoomVideoSDK_TESTMIC_STATUS status) = 0;
virtual void onSelectedAudioDeviceChanged() = 0;
virtual void onCameraListChanged() = 0;

// Network callbacks
virtual void onUserVideoNetworkStatusChanged(ZoomVideoSDKNetworkStatus status,
                                            IZoomVideoSDKUser* pUser) = 0;
virtual void onProxyDetectComplete() = 0;
virtual void onProxySettingNotification(IZoomVideoSDKProxySettingHandler* handler) = 0;
virtual void onSSLCertVerifiedFailNotification(IZoomVideoSDKSSLCertificateInfo* info) = 0;
```